**Q: We log every allow/deny decision from our Inference hooks endpoint to a database. I was going to generate a fresh UUID per incoming call as the key. Any reason not to?**

Key those records on the value of the `webhook-id` header instead. With Inference hooks, which only Claude Enterprise organizations can use, Anthropic gives each delivery to your AI security server a unique `webhook-id` and reuses it when retrying after a connection failure. An ID you mint on arrival would differ between two attempts at the same delivery, whereas `webhook-id` stays the same and works as an idempotency key. The same value appears in the request body as `request_id`. In each record, save the verdict you returned along with its `reference_id`.